Six weeks after a drone-mapping company rolled out Claude Code to its engineers, the head of engineering asks how the tool is being used. A developer on the internal tools team starts drafting a chart of tokens and spending, then realizes that this answers a different question.

On Claude Platform, these are jobs for separate APIs. The Analytics APIs report use: either Claude Code use, or how people use Claude in Claude Enterprise, the kind of organization meant for apps such as claude.ai. Token usage and cost come from the Usage and Cost Analytics API, despite the similar name.

So the developer answers the question about Claude Code with the Analytics APIs and turns to the Usage and Cost Analytics API only if the chart also needs tokens and cost. Both routes begin with getting an admin credential.